**Field card: MCP access controls in Claude Managed Agents**

MCP (Model Context Protocol) servers bring third-party services such as GitHub, Asana and Linear to an agent in a standard form. The entries below cover the settings that decide which MCP tools the agent sees and which credentials it connects with.

**`default_config`** sits on an `mcp_toolset` entry in the agent's `tools`. Setting it to `{enabled: false}` turns off every tool from that server unless a tool is switched on individually.

**`configs`** is the per-tool list on the same entry. Combined with a disabled default, it forms an allowlist:

```json
{
  "type": "mcp_toolset",
  "mcp_server_name": "linear",
  "default_config": { "enabled": false },
  "configs": [{ "name": "example_tool", "enabled": true }]
}
```

Here `example_tool` stands in for a real name. Write the bare tool name, as the server reports it.

**Fields inside a `configs` item** are limited to `name`, `enabled` and `permission_policy`. An item has no `type`, and the web settings that `web_search` and `web_fetch` accept in the agent toolset have no place here.

**`vault_ids`** belongs to the session, and it lists the vaults (credential stores managed by Anthropic) that the session uses:

```json
{
  "agent": "agent_abc123",
  "environment_id": "env_abc123",
  "vault_ids": ["vlt_abc123"]
}
```

You can set it only in the create request. `sessions.update()` has no way to alter it afterward.

**The server URL** is the link between the two sides. An MCP credential in a vault is bound to one MCP server URL, and Anthropic looks for the credential whose URL matches the server being contacted. Matching is normalized, so host casing or a trailing slash does no harm, while a different path or subdomain breaks it.